Identical rates do not guarantee identical bills. Two Claude models share a price of $4.00 USD per million input tokens and $20.00 USD per million output tokens, yet the number of tokens each one uses on a job can be different. The pair is Claude Opus 5.5 and Claude Opus 5.6. An estimate worked out for the 5.5 model therefore works as a guide to what the 5.6 model will cost, with the caveat that the token counts behind it may not carry over exactly.